**Questions about chat and session tags in the Usage and Cost Analytics API**

*What do these tags label?*
They mark work that happens outside claude.ai projects: ordinary chats, Claude Code sessions and Cowork sessions. With them, a Usage and Cost Analytics API report can count that work under a tag such as a cost code, together with the organization's projects.

*Who can run such a report?*
Eligible Claude Enterprise organizations. The feature is in beta, and its beta header is `analytics-usage-cost-2026-08-24`.

*When is it the right report?*
Two situations call for it. In the first, you charge costs back to departments or clients, and part of their work takes place outside any project. In the second, you want to learn who has usage that no department has been assigned. If project tags are the only thing you intend to count, the report by project tag is the one to use.

*Which value does a given piece of usage count toward?*
That depends on where the usage happened. Inside a project, it counts toward the value set on the project. Outside a project, it counts toward the value on the chat or session itself.

*Does editing a tag rewrite history?*
No. Earlier usage keeps the value it had when someone later changes the tag. It also keeps that value when the chat or session is moved into a project or out of one, with an exception: some older usage does not follow this rule after a move.